A graduate student installs the Python package listed among a project's prerequisites, types the command it provides, and gets an import error before anything runs. He wonders whether he broke his environment. The LEARNINGS.md file of Anthropic's archived Long-Horizon Coding Agent demo (anthropics/riv2025-long-horizon-coding-agent-demo) reported this same failure and traced it to the package. Running

```bash
pip install bedrock-agentcore
```

installed the SDK and registered an `agentcore` command-line entrypoint, meaning the module that the command launches. That entrypoint pointed at `bedrock_agentcore.cli`, a module that did not exist, and the command stopped with:

```
ModuleNotFoundError: No module named 'bedrock_agentcore.cli'
```

The demo's notes work around the problem by managing runtimes with the AWS CLI, through `aws bedrock-agentcore-control`.